**How sessions can bypass the self-hosted Agent Proxy**

Sessions on a Claude Code runner can skip the proxy and connect directly for two reasons. Some `claude` lacks Agent Proxy support, whether it is the runner's own or one launched by a lifecycle hook or wrapper script, or a wrapper drops the runner's environment. The remedy has three parts: every `claude` gets updated, every wrapper forwards the runner's environment, and the runner egress rule is applied. The symptom to watch for is a test session that leaves no entries in the self-hosted Agent Proxy's log.